**I'm wiring up my own HTTP client to delete a domain from a Claude Tag Bundle. What do I put in the version and beta headers?**

The Delete Bundle Domain method in the beta Claude API accepts two optional headers. `anthropic-version` is a string, and `anthropic-beta` is an array of AnthropicBeta values. Anthropic's example request for this method sets them as follows:

```
anthropic-version: 2026-10-21
anthropic-beta: experimental-claude-tag-2026-10-21
```

The date `2026-10-21` appears in both, once as the whole version string and once as the ending of the beta value `experimental-claude-tag-2026-10-21`. Both headers are marked optional, and copying these two values makes your request to `DELETE /v1/organizations/claude_tag/bundles/{bundle_id}/domains/{domain_id}` match the example.